How much output room should a Claude API agent get? The default answer is 64,000 tokens, delivered by streaming because of the size. That figure also serves as the published starting point when effort is `xhigh` or `max`. If losing even one attempt to truncation is expensive, the allowance can rise as far as the model's maximum output. A number recommended for the target model in the Effort parameter documentation takes precedence over 64,000. The request parameter that holds this allowance is `max_tokens`.